To attract more qualified applicants, employers who hire through Braintrust can get help writing compelling job postings quickly. The help comes from an assistant powered by Claude, which Braintrust, an AI-powered recruiting platform, offers to its clients under the name Job Description Generator. It appears among the key features covered in Anthropic's case study of the company.